Lesson 2 in Lina Ochman's September 10, 2026 article on Anthropic's Claude SMB Tour is that small business owners use AI to manage important work but worry about accuracy. She wrote that what resonated most was treating Claude like a new employee at first, building trust over time and delegating more as it gains context. One example she gave was Rick Smith, owner of Broadcast Blinds, who prompts Claude to flag when it is assuming versus knowing.